`--transform-error` takes a path and applies it to the error response of a failed request in `ant`, Anthropic's CLI for the Claude API. It is the failure-side counterpart of `--transform`, which extracts fields from a successful response with a GJSON path. Given `error.message` as the path and `-r` for a bare value, it yields just the error message:

```sh
ant beta:agents retrieve --agent-id bogus --transform-error error.message -r
```

That message goes to stderr from `ant` 2.17.0; earlier versions wrote it to stdout.